Ben's midterm essay came back with a low grade and the single comment "conclusory." He has written three more practice answers since then and cannot tell whether he is repeating the same mistake. The Law Student Plugin in Anthropic's claude-for-legal repository has a grading skill for essays in IRAC form (issue, rule, analysis, conclusion):

```
/law-student:irac-practice
```

It grades the student's IRAC essay on structure, issues, rules and analysis. It also tracks patterns across sessions, which matters to Ben because a habit that recurs in several essays is what he is trying to detect. The skill never rewrites the essay. It is one of the plugin's learning-mode skills, deliberately built not to write the thing for the student, on the view that students learn by doing. Ben gets the assessment and makes the fixes himself.